A platform engineer at a media company has written separate glue code for each app that connects Claude to the firm's asset catalog. She has heard colleagues mention an open standard for this and wants to learn both the server side and the client side.

The standard is the Model Context Protocol (MCP), and Claude Academy's course "Claude with Google Cloud's Vertex AI" has a module with that name. After introducing MCP, it explains MCP clients and walks through project setup. She would then study defining tools with MCP, the server inspector and implementing a client. Resources take two lessons, one on defining them and one on accessing them. Prompts take two as well: Defining prompts and Prompts in the client. An MCP review and a quiz finish the module.